**Why Claude Code can still reach URLs after WebFetch is denied**

A Claude Code session can keep downloading from the web even when an administrator has denied the WebFetch tool. The reason is that the denial covers only Claude's fetch tool, and an allowed Bash tool can run `curl` or `wget` against any URL. Narrowing the hosts that such shell commands can contact belongs to another layer, Bash sandboxing. Administrators shouldn't treat that sandbox as a security boundary, because it isn't one.